Marta, a data engineer, renames a Claude Code session to `etl` and sees it come back with two extra words attached to the name. She suspects a bug, until she notices a terminal from the morning that is still running a session called `etl`.

The longer name is intended. Claude Code 2.1.232 (August 13, 2026) made interactive sessions on one machine keep unique names. If a session is started with, or renamed to, a name that another live session already uses, Claude Code gives it a variant in the form `name-word-word` and tells the user. Marta can keep the variant or rename the session to something that no other live session on her machine is using.